Which models take 974 additional input tokens for file viewing and editing with `text_editor_20250728`? The group covers Claude 4.7 and later models, and it also includes one model whose name has no version number to compare against 4.7. A developer budgeting tokens for the text editor tool should use the 974 figure, not 745, for that model, which is Claude Mythos Preview.